Claude Models on Google Cloud (Anthropic managed) has no data retention policy of its own: it uses the policy of the first-party Claude API at `api.anthropic.com`. The same holds for Claude Platform on AWS. Anthropic is the data processor on both, and zero data retention (ZDR) is available on each of them on request, through your Anthropic account representative. ZDR here refers to Legacy ZDR, the arrangement in which prompts and responses are not stored at rest after the response is returned, except where needed to comply with law or combat misuse.